**Q: Writing a cleanup job for old Claude Enterprise chats. Do artifacts need their own delete step?**

Code artifacts do. When an Enterprise Admin API key with `delete:compliance_user_data` deletes a chat through the Compliance API, the chat's other artifacts are removed along with it, but its code artifacts stay. Claude Docs documents are one example of a code artifact.

You won't need an additional delete scope for that second step. `delete:compliance_user_data` can also delete code artifacts, as well as files, projects, and project documents. It does not cover read endpoints, so a job that looks up chats and artifacts first also needs `read:compliance_user_data`. Both scopes work only while the Compliance API is on.